Switching models in Claude Code leaves each model with its own auto-compact window as of version 2.1.288, because `/autocompact` now stores that window separately for every model. The release also shortened a command name. Running the longer form below still works, though it prints a notice, and the current name is `claude purge`.

```
claude project purge
```